On Monday morning, Tomás, a support lead at a bicycle rental company, faces a weekend's worth of customer messages. Some are answered, some are waiting, and a few belong with a colleague. He wants to sort them all in one sitting.

His team's messages sit in a TimelinesAI WhatsApp Business API inbox, so the Business API Inbox for WhatsApp plugin by IniTech Software (TimelinesAI) covers the job from Claude. He starts by finding the chats that need a reply. After that, the plugin offers five actions: replying, sending approved templates, labelling chats, assigning them and closing them. Tomás can answer the simple questions, assign a damage claim to a teammate, label the booking requests and close the finished conversations. Because the messages are real, he checks each one before it is sent.